Watching a proof search stall in its early rounds, a postdoc in graph theory asks whether the coordinating session will notice and bring in higher-effort helpers sooner.

Under the math-proof plugin's `/math-proof:siege` skill, it will not. The skill works in numbered rounds, and each round sends out a wave, a batch of questions answered in parallel by workers. The round at which it escalates is called ESC_ROUND. Judge steps always use the sub-agent `math-proof-judge`. Round waves and their re-runs use `math-proof-worker` in rounds before ESC_ROUND, and `math-proof-worker-deep` in round ESC_ROUND and every later round.

The orchestrating Claude session is told that this choice is "purely by round number, never by your own view of how the attempt is going." The postdoc can therefore tell which worker type answered a round's question by comparing that round's number with ESC_ROUND.